A freelance developer likes to run every installation step herself so she knows what each one changes. The Chat SDK × Claude Managed Agents quickstart, a browser research analyst in the anthropics/claude-quickstarts repository, can be set up by hand with four commands run in `managed-agents/chat-sdk`:

```bash
npm install
cp .env.example .env
npm run setup
npm run dev
```

After copying the example file to `.env`, she adds `ANTHROPIC_API_KEY` there, or skips it if she has already run `ant auth login`. The command `npm run setup` is one-time: it creates the agent and its sandbox environment and prints their IDs, which she pastes into `.env`. Finally, `npm run dev` starts the server, and she opens http://localhost:3000 and asks for a brief on any topic. The quickstart needs Node 22.9 or later.